**Q: How do I turn match results from Anthropic's zero data retention eligibility list into a yes or no?**

There are three outcomes, and both kinds of match depend on who holds the agreement with you.

- **The domain matches:** the end customer is eligible for zero data retention (ZDR) if the legal name on the list is the company that has the agreement with you. If it's a different company, they aren't eligible through the list.
- **Only the legal name matches:** they're eligible once you verify that it's the company that has the agreement with you.
- **Nothing matches:** they aren't eligible through the list.

No match isn't always final. If Anthropic approved eligibility criteria for you in writing, apply those to the unmatched end customers.